Custom content documents leave chunking to the developer. Among the three document types for Claude API citations, this is the only one on which the API performs no additional chunking, since plain text and PDF are both split into sentences. Citations into a custom content document use block indices, which are 0-indexed positions in the list of content blocks supplied. The type is best for lists, transcripts, special formatting, and cases that need more granular citations.